**My plan for our Zoom webhook handler is to return 200 right away and push the slow work onto a queue. Is that what's expected, or should I finish processing before replying?**

Your plan matches what's expected. The "Server-to-Server OAuth With Webhooks" guide in the partner-built Zoom plugin for Claude, part of Anthropic's knowledge-work-plugins repository, treats it as a hard requirement: "Respond `200` quickly; do heavy processing asynchronously." The guide's architecture describes the same shape, with a webhook handler that verifies the request's authenticity and enqueues asynchronous work. Keep that verification in your handler, because checking request signatures (and/or following Zoom's verification guidance) is also on the guide's list of hard requirements. Finishing the heavy work for a meeting, webinar or recording event before replying would go against the guide.